**Q: Claude ran `cd infra && terraform plan`, but my plugin with `"cli": ["terraform"]` was never suggested. Why?**

Claude Code recorded `cd` for that command. The `cli` signal, set under `relevance.signals` in a plugin's `marketplace.json` entry, is an exact match against the names of shell commands Claude has run this session. Claude Code records one name per shell command: the first token after any leading environment variable assignments and `sudo`. A compound command contributes only its leading command, so `cd infra && terraform plan` yields `cd`, while `sudo terraform plan` yields `terraform`.

To catch Terraform work that starts with another command, add a second signal, such as one for files Claude reads:

```json
"signals": {
  "cli": ["terraform"],
  "filesRead": ["**/*.tf"]
}
```